`strictKnownMarketplaces`, the managed Claude Code allowlist for plugin marketplaces, accepts eight values in an entry's `source` field: `github`, `git`, `url`, `file`, `directory`, `hostPattern`, `pathPattern`, and `skills-dir`. The types don't all match in the same way. Most of them match exactly. `hostPattern` and `pathPattern` match by regex, and a `github` entry can use an owner wildcard, written `"<owner>/*"` and supported on v2.1.223 or later.